**How to work through a session with Learning Output Style**

These steps follow the claude.com marketplace description of Learning Output Style, a plugin for Claude Code.

1. **Install the plugin and open a session.** Activation is automatic at session start once the plugin is installed. No slash commands or special invocations are required.

2. **Work on your coding task as usual.** You do not have to ask for a pause. Claude stops at strategic points by itself to request your input.

3. **Expect a request in place of a full answer.** The plugin's learning mode pauses at meaningful decision points. There, Claude asks you for code and does not provide the complete solution.

4. **Read what Claude has prepared.** When it requests your contribution, Claude sets up the file context with function signatures and gives an explanation of the trade-offs involved.

5. **Write your part.** The requested contribution is short, at 5-10 lines of code.

6. **Watch for insight blocks.** An insight block is the distinct format in which the plugin presents its educational insights during a coding session. These insights are brief explanations, and they cover codebase patterns, design decisions and implementation approaches.

Steps 4 and 6 describe two kinds of explanation. The trade-off explanation accompanies a request for your code, while the insights are something the plugin provides additionally during the session.